# The join button that refuses a blank field

While trying out a sample app, a QA tester named Dmitri leaves the passcode box empty because the screen says it can be skipped. The app then won't let him into the meeting, and he has to decide whether to file the bug against the library or the sample.

The troubleshooting notes for the React Native Meeting SDK in the Zoom partner-built plugin (anthropics/knowledge-work-plugins repository) describe this mismatch between the example and the API shape. According to the notes, the example UI prompts "Password Optional," but its code blocks the join if the password is empty. The wrapper's type allows an optional `password`, and runtime behavior depends on the meeting's configuration.

The block Dmitri hit therefore comes from the example's own code. An optional type does not guarantee a successful join either, so his report should record how the test meeting was configured.